**Design note: Go and Java clients for Claude Models on Google Cloud (Anthropic managed)**

A team running one Go service and one Java service against Claude Models on Google Cloud (Anthropic managed) needs a credential plan for each, because these two SDKs differ from the rest.

**Go.** The token provider option, `TokenSource`, takes an `oauth2.TokenSource`, and the Go client caches the resulting token until it expires. In the other SDKs, the client asks the provider for a token on each request and the developer handles caching and refresh. Go also has no option for passing a Google credentials object. Its choices for supplying a credential are therefore a token source or Application Default Credentials (ADC).

**Java.** `GoogleCloudBackend.fromEnv()` reads ADC along with the environment variables for project, workspace, location, and base URL:

- `ANTHROPIC_GOOGLE_CLOUD_PROJECT`, then `GOOGLE_CLOUD_PROJECT`
- `ANTHROPIC_GOOGLE_CLOUD_WORKSPACE_ID`
- `ANTHROPIC_GOOGLE_CLOUD_LOCATION`
- `ANTHROPIC_GOOGLE_CLOUD_BASE_URL`

For an explicit credential, Java accepts a Google credentials object through `.googleCredentials()` or a token provider through `.bearerTokenSupplier()`. The token provider takes precedence over the object.

**Shared configuration.** Neither client has its own environment variable for the credential. If a service authenticates with a service account key file, the deployment sets ADC's `GOOGLE_APPLICATION_CREDENTIALS` to the path of that file. Should the team prefer Workload Identity Federation or service account impersonation, the setup matches what any Google Cloud API requires.

**Proxy variant.** Where a proxy attaches the token, Go sets `SkipAuth` and Java calls `.skipAuth()`. The client then sends no `Authorization` header, and the setting can't be combined with the credential options.